**Q: Our eval harness is flaky and won't be repaired before the next hill-climb comparison on our Claude app. How should I treat the broken cases meanwhile?**

A: Repairing the harness is the real fix in `/claude-api hillclimb`; the interim handling depends on how the failure was recorded. Cases that errored before producing a scorable output, such as timeouts or rate limits, are excluded from the denominator until the repair lands. Cases that the harness scored as zero for infrastructure reasons (transcripts showing exhausted retries, stall ceilings or empty outputs) work differently: you have to decide a handling rule for them, and you decide it before comparing any scores. Content edits won't move either group.